Careful selection and trusted sources still matter when adding skills or plugins in Claude, Claude Cowork, or an Enterprise plugin marketplace, even for an item that came back with a pass. The reason lies in the scope of the automated check: it hunts only for third-party items designed to misuse access, and passing it doesn't guarantee safety in every respect. That check is skill and plugin scanning, available on Enterprise plans.